**Encryption keys** is the section of the Claude Console's Data retention page where you add a key for customer-managed encryption keys (CMEK) on Claude Platform on AWS. If it isn't visible, choose **Organization** from the dropdown menu at the top. Click **Add key** and type a **Display name**. In the **KMS key ARN** field, select your AWS KMS key. When the key isn't listed, click **Enter ARN manually** and paste its ARN. Finish by clicking **Add**.